The founder of a coffee subscription business tells Claude to fetch a competitor's ads, and she is surprised when Claude pauses to ask permission instead of registering the missing competitor on its own.

Claude is following the QuickDesign skill, which says never to auto-add a brand that is missing from Spy Brands, QuickDesign's competitor ad library. Every add goes through `AskUserQuestion` first, even when the user has plainly asked for the ads.

The skill gives several reasons. `quickdesign spy add` is a paid, auth-only endpoint with no rate limit. The call hits Meta Ad Library and inserts a row into a public database. A brand added by mistake is also hard to undo: until `spy remove` ships, a misadded brand needs manual cleanup. Claude therefore waits for the founder to choose the add option before it runs `quickdesign spy add`.